Bringing GCP cloud accounts onto the Eon platform involves preparing the GCP environment and connecting organizations, folders, or projects. Users of the Eon plugin in the Claude marketplace get guidance on both steps, along with help viewing their existing connections, from one of the plugin's five skills. It is listed under the name gcp-onboarding.